**Which computer use calls arrive without parameters?**

An empty `input` object is normal for some desktop actions in Claude API computer use. Capturing the whole display as an image needs no arguments, and neither does reporting the pointer's `[x, y]` as text. Pressing or releasing the left button also takes none, since both happen wherever the cursor already is; a prior `mouse_move` puts it there. In `computer_toolset_20260801`, the four actions that take `{}` are `screenshot`, `cursor_position`, `left_mouse_down` and `left_mouse_up`.

```json
{ "type": "tool_use", "id": "toolu_...", "name": "screenshot", "toolset_name": "computer", "input": {} }
```